**Support reply: "I uploaded a PDF to Claude and can't place the table boxes on the page"**

Thanks for the sample report. The drift you see has a known cause. When a document goes through Claude's PDF support, its pages are rasterized (converted to images) on the server, at dimensions you don't control. The coordinates Claude returns refer to those images, so they can't be reliably mapped back onto your page.

For bounding boxes or points on PDF content, render each page to an image in your own code and send that image.

Rendering alone may not be enough. Claude's coordinates are pixel positions in the image after it has been resized to the model's native resolution. There are two general ways to deal with that: resize before uploading so the values map one-to-one onto the image you hold, or rescale the returned values when pre-resizing isn't possible. Since you are producing the page images, take the pre-resize route.

Please don't assume a page escapes resizing because its sides are short. Claude also enforces a visual token budget, with cost computed as `⌈width / 28⌉ × ⌈height / 28⌉`, and overlooking it is the most frequent reason boxes fail to line up. An A4 page at 130 DPI is 1075×1520 px and costs `39 × 55 = 2145` tokens. The outcome depends on your model's resolution tier:

- **Standard tier:** both sides are below the 1,568 px edge limit, but the cost exceeds the 1,568-token budget, so Claude works on 924×1307. Upload that size.
- **High-resolution tier:** 2,145 tokens is inside the 4,784-token budget, the page is left alone, and coordinates apply directly to the 1075×1520 image.

Check which tier your model belongs to before choosing the target size.